# Test plan: regression cases for a move to Claude Opus 5.6

These cases target a Messages API client being switched to `claude-opus-5-6`. The first four inspect outgoing requests for content that can draw a 400 error, and the last exercises response handling.

| Case | Check | Passes when |
| --- | --- | --- |
| A | Sampling fields | `temperature`, `top_p` and `top_k` are all absent |
| B | End of `messages` (`Messages` in C# and Go) | It is not a prefilled assistant turn |
| C | Type of `tool_choice` (`toolChoice` in Java and PHP, `ToolChoice` in C# and Go) | It is `auto`, `none`, or left at the default `auto` |
| D | Computer use declaration | It names `computer_toolset_20260801`, with no earlier tool version |
| E | Response with a leading `thinking` block | The text is still extracted |

**Case C.** Any feature that used to force a tool needs a second test. Claude Opus 5.6 doesn't accept forced tool calls, so the prompt has to ask for the call, and the test should confirm that this wording is present.

**Case D.** A correct declaration is not the whole job for code coming from Claude Opus 5, 4.8, 4.7, 4.6, 4.5, 4.1 or Claude Sonnet 5. The new toolset also changes the agent loop, so the loop needs end-to-end coverage.

**Case E.** Build a fixture whose first block is `thinking` and whose second is `text`, because Claude Opus 5.6 can return them in that order. In Python, the reader under test should work like this:

```python
for block in response.content:
    if block.type == "text":
        print(block.text)
```